Jonas builds a customer portal where users open and close a meeting panel many times in one visit, and his team has an update scheduled next month. He wants to know what should happen when the panel closes, and what to review before shipping.

The Zoom plugin in Anthropic's knowledge-work-plugins repository addresses both under "Confirm Cleanup + Upgrade Posture" in its preflight runbook for the Meeting SDK Web Client View. When a session ends, the app should leave the meeting and release SDK resources cleanly. During component or app teardown, it should remove its listeners and subscriptions.

For the upcoming release, the runbook says to re-check the quarterly version enforcement windows before release updates. Jonas adds the leave, release and listener removal to his panel's teardown, and puts the enforcement-window check on the team's pre-release list.